# Worked Example: A Final-Pay Question With Thin Search Results

An HR business partner is using wage-hour-qa, a skill in the employment-legal plugin of anthropics/claude-for-legal. The skill is meant for any employment law question and is called as `/wage-hour-qa` followed by the question:

```
/wage-hour-qa When is final pay due?
```

Once the state is established, the skill has Claude research that state's rule. Because many states time final pay differently for terminations and resignations, Claude is to check for that split, and for any waiting-time or late-pay penalty. Had the question concerned meal or rest breaks, the parallel task would be the state rule plus any penalty pay for missed breaks.

Suppose the configured legal research tool, which may be Westlaw, CourtListener or a firm platform, returns almost nothing. The "No silent supplement" rule now applies: Claude reports what turned up and stops, without turning to web search or model knowledge unasked. The scripted message opens, "The search returned [N] results from [tool]. Coverage appears thin for [jurisdiction / question]." Four choices follow:

1. Broaden the search query.
2. Try a different research tool.
3. Search the web, with tagged results to be checked against a primary source before relying on them.
4. Flag the question as unverified and stop.

Accepting lower-confidence sources is a lawyer's decision. If counsel picks the third option, the new citations appear as `[web search — verify]`, beside any connector results marked `[Westlaw]`, `[CourtListener]` or an MCP tool name. A statute that the HR partner pasted in would read `[user provided]`, and anything recalled from training data `[model knowledge — verify]`. Counsel should check the `verify` items first, since they carry higher fabrication risk, and the tags are never removed or merged.